Four old university friends are going hiking abroad, and Kamal Fernandez has ended up holding the pieces: a flight confirmation in one inbox, a guesthouse address in a chat thread, train times on a napkin, museum tickets as screenshots, and travel documents somewhere else again. Half of it is still changing.

Tineo, a travel-planning service that connects to Claude as a marketplace plugin, is built around one shared itinerary. It brings flights, stays, transport, activities, tickets and travel documents together in that single place. Kamal can plan it with his friends and with an AI assistant, and the itinerary can be built and updated as plans take shape, so a late decision about the guesthouse simply becomes an edit. Using it with Claude requires a Tineo account, and edits change the itinerary without touching the actual reservations.